**The jsonpath filter for outdated owners**

This filter selects PVCs, Secrets, pods and Services whose first owner reference still says `agents.x-k8s.io/v1alpha1`. The self-hosted Claude Managed Agents move to Agent Sandbox `v1beta1` on GKE runs it in each environment's namespace and patches every match, so that deleted sandboxes don't leave volumes and Secrets behind:

```bash
for object in $(kubectl -n cma get pvc,secrets,pods,services -o jsonpath='{range .items[?(@.metadata.ownerReferences[0].apiVersion=="agents.x-k8s.io/v1alpha1")]}{.kind}/{.metadata.name} {end}'); do
  kubectl -n cma patch "$object" --type=json -p '[{"op":"replace","path":"/metadata/ownerReferences/0/apiVersion","value":"agents.x-k8s.io/v1beta1"}]'
done
```

If an admission policy refuses the Secret edits, omit `secrets,`. Afterwards, whenever a sandbox from before the move is deleted, delete the Secrets whose names start with `<sandbox-name>-nonce`.